Priya runs the web side of a small tutoring business, and parents keep asking for live lessons inside the booking site. She has no wish to design video tiles, mute buttons and a chat window herself.

The Zoom Video SDK UI Toolkit is made for this case. It is a set of ready-made interface components from Zoom that add video conferencing to a web application, so nobody has to build the call screen from scratch. Zoom's partner-built plugin for Claude, kept in the anthropics/knowledge-work-plugins repository on GitHub, describes the toolkit as "a complete, production-ready video interface that works across frameworks." In practice, Priya installs the toolkit package, adds a backend endpoint that issues session tokens, and lets the toolkit draw the call inside an element on her lesson page.